A risk-minded operations manager assumes that each safeguard added around his company's AI agents will slow the team down, so he hesitates to ask for more. Ramp's CTO holds a different view. In Office Hours with Boris Cherny, creator of Claude Code at Anthropic, Rahul Sengottuvelu said Ramp had tried to implement safeguards at various levels of the stack, had put in a lot of layers of defense, and would continue to do so.

He argued that the number of layers is what allows Ramp to move faster and to give an agent more agency and more access. The principle he described for setting those limits was short: "at every part of the stack, we've done everything we can to give the model what it needs, but nothing more." By his account, more layers and wider agent access go together at Ramp.